`client.messages().batches()` and its beta twin `client.beta().messages().batches()` are the two entry points to the Message Batches API in the Claude Java SDK. That API processes Messages API requests asynchronously at 50% of standard prices. The first path serves ordinary batches. The second is the one to use for any batch that needs a beta feature, and it pairs with params classes from `com.anthropic.models.beta.messages.batches` and with result classes that carry a `Beta` prefix.